Someone who wants management's reasons for Apple's fiscal 2023 sales changes would need the Form 10-K's MD&A (Management's Discussion and Analysis) section or the earnings press release, because the consolidated financial statement PDFs carry the numbers without segment commentary or narrative explanation. Claude Haiku 5.5 pointed this out in its Q4 FY23 extraction report. The gap is visible in the sample output of the Claude Cookbook recipe "Using Haiku as a sub-agent", which passes only those statement PDFs to its sub-agents.